Smart reports are a feature of Analytics in Claude Enterprise. They are reports that Claude writes about how a team uses Claude, drawn from a sample of the team's sessions. Smart reports are off by default. They aren't designed for evaluating individual performance or making employment decisions, and they shouldn't be used for either purpose.